A release engineer gets woken for two kinds of trouble: builds going red from a flaky test, and server errors climbing right after a deploy. He handles both by hand and wonders what an agent could reasonably take over.

Stage 6 (Maintain) of the AI-native SDLC playbook covers both at its 3σ tier, reached when a metric reads more than three standard deviations above its rolling mean. There Claude, running as the monitoring agent, may act, though only by opening a PR into the review gate or triggering a pre-approved runbook.

When the CI test failure rate breaches 3σ, the agent quarantines the flaky test or opens a revert PR, and the review gate decides. When the post-deploy 5xx rate breaches 3σ with a deployment in the window, the agent triggers the existing rollback pipeline. He needs that rollback path in CI/CD as a prerequisite.